On-demand compaction is a Claude API feature that Anthropic announced in beta on September 14, 2026. It lets an application decide when a conversation gets summarized, instead of waiting until the conversation hits a limit. The result is a signed compaction block, which summarizes the messages the application sent. The beta covers select models on the Claude API.